A teacher preparing a lesson sees Claude pause on a link and worries that refusing will end the whole job. She also remembers three buttons last time and now counts only two.

She is looking at the web fetch prompt in a Cowork task on her computer. Its choices are:

* **Allow once**: Claude fetches this link.
* **Deny**: Claude doesn't fetch this link and continues without the page, so the task goes on.
* **Allow all for this website**: Claude fetches this link and later links to the same host name in this task, until Claude Desktop restarts.

Some prompts don't have the third button, which explains her count. She should check the full address before choosing. These options describe the latest version of Claude Desktop; earlier versions and cloud tasks can differ, and not every account has the prompt.